**Filling the gaps in a daily Claude usage chart (Python)**

A day with no usage yields no row, so a chart needs its own zeros, except on recent days, where a gap may mean the data is still on its way. Collect rows by day first, keeping the grouping your legacy daily report used. With the Anthropic Python SDK:

```python
client = anthropic.Anthropic()

rows = client.beta.organization.analytics.usage.list(
    starting_at="2026-09-01T00:00:00Z",
    ending_at="2026-09-08T00:00:00Z",
    time_bucket_width="1d",
    group_by=["model"],
    limit=1000,
)

by_day = {}
for row in rows:
    by_day.setdefault(row.starting_at, []).append(row)
```

Rows aren't chronological unless the request includes `order_by=time&order=asc`. The call reaches the usage endpoint of the beta Usage and Cost Analytics API.